The web fetch tool of Claude Platform accepts a URL only after it has appeared in the conversation through one of three routes: a user message, a client-side tool result (output that the application returns from its own tools), or an earlier web search or web fetch result. An address found solely in Claude's own output does not qualify. The `url_sources` parameter narrows the rule further by stopping client-side tool results from counting. These limits minimize data exfiltration risk, but residual risk remains and deserves careful consideration.